Professor Daniel MacArthur of the Centre for Population Genomics described the diagnostic gap for genetic disorders in Anthropic's customer Q&A on the Garvan Institute. At the time of the interview, he said, over half of all affected families could not be given a clear answer as to exactly which DNA change is responsible. He listed the consequences: such families are less likely to get family counselling, less likely to understand what the future looks like for their child, and much less likely to reach targeted therapies or clinical trials.